**Okta tokens arrive without email or groups**

Hana manages Okta for a logistics firm. While connecting it to Claude apps gateway, the private endpoint that developers sign in to before using Claude Code, she inspects a token and finds no email address and no groups.

That is how the Okta org authorization server behaves: its id_token is thin and omits both. Setting `userinfo_fallback: true` in the `oidc` block of `gateway.yaml` makes the gateway fill them in from `/userinfo`. Anthropic's AWS example (a working example, not a supported production deployment) uses this block:

```yaml
oidc:
  issuer: https://example.okta.com
  client_id: 0oa1example2
  client_secret: ${OIDC_CLIENT_SECRET}
  allowed_email_domains: [example.com]
  userinfo_fallback: true
  scopes: [openid, profile, email, offline_access, groups]
```

Hana swaps in her own Okta values and email domain. Groups need two things: the `groups` scope must be requested, as above, and the Okta app's groups claim filter must allow them. Okta emits none otherwise.